**`client.messages.parse()` errors at `schema_enforcement_failed`**

`client.messages.parse()` in the Claude SDK raises an error if the JSON is cut short at `schema_enforcement_failed`, the schema mismatch stop reason on models later than Claude 5.5. Python raises `pydantic.ValidationError`; TypeScript raises `AnthropicError`. Stream helpers with an output format do the same. The error doesn't name the stop reason. Either catch it, or call `client.messages.create()` and check the stop reason first, as in this Python fragment where `response` comes from `create()`:

```python
if response.stop_reason == "end_turn":
    texts = [block.text for block in response.content if block.type == "text"]
    data = json.loads(texts[-1])
```